**Largest file size (MB)**, in the beta file checks of Inference hooks for Claude Enterprise, accepts whole numbers from 1 to 30. The default of 30 is also the ceiling, and 1 MB here is 1,048,576 bytes. **Files over the limit** settles the fate of a covered file that exceeds it. **Block (default)** refuses the file, except in shadow mode or outside the rollout percentage. **Allow with no check** passes it without sending your AI security server a file frame, so enlarging a file beyond the limit lets a member skip the check.